`transparency_log_leaf_index` is a field on Access Transparency events served by the Activity Feed of Anthropic's Compliance API. It gives the event's zero-based position in the organization's transparency log, the beta append-only record of those events. The field is a pointer, not a proof. Always verify inclusion, meaning that the event is present at that position, before treating the event as committed in the log.